# Tutorial: mapping Slack channel IDs to Claude Tag API IDs in Python

Every channel in the Claude Tag API, a beta for Claude Enterprise organizations, has two identifiers: Slack's own (starting with `C` or `G`) and the one the API issues (starting with `slch_`). This tutorial builds a dictionary from the first to the second with the Python SDK.

```python
client = anthropic.Anthropic()

channels = client.beta.organization.claude_tag.slack_channels.list(
    slack_workspace_id="T01ABCD2EFG"
)

api_ids = {}
for channel in channels:
    api_ids[channel.slack.channel_id] = channel.id
```

The `slack_workspace_id` argument is Slack's own ID for the workspace. The `for` statement drives the SDK's auto-paginating iterator, which fetches further pages as the loop needs them.

**Completeness.** A page holds up to 20 items unless `limit` says otherwise, but that figure only sizes one response. The iterator keeps requesting, so the dictionary is not capped at 20 entries. If you set `limit`, stay within 1–100, because any other value returns `400` on every list. Code that pages by hand has an extra trap: a page of channels may arrive with fewer channels than the limit, or with none, while a cursor remains. The list ends only at `"next_page": null`.

**Order.** Channels arrive newest first by `created_at`. The API offers no alternative ordering, so sort in Python if you want something else.

**One channel only.** Building the whole dictionary is unnecessary when you need a single entry. Add Slack's channel ID to the same call:

```python
match = client.beta.organization.claude_tag.slack_channels.list(
    slack_workspace_id="T01ABCD2EFG",
    slack_channel_id="C01ABCD2EFG",
)
```

That form is a lookup and does not page. Any cursor or valid limit you send is ignored, and no cursor comes back.